**Q: I like the idea of projects in Claude Cowork, but honestly I'm not sure which of my work deserves one. Any guidance?**

A project is a workspace for one stream of work, and three kinds suit it well. The first is a client or account: meeting prep, follow-ups and review drafts all happen inside the project, and Claude picks up the relationship along the way. The second is a recurring deliverable, such as a monthly report or quarterly review, where each cycle is a new conversation in the same project and builds on the last one. The third is a launch or initiative, like a redesign or migration, with its briefs, decisions and status updates kept in one place until it ships.